An empty risk list in a recommendation memo makes a claim of its own: it reads as though the analysis looked for risks and found none. No real trade study supports a claim that strong, since even the winning design has open risk. On those grounds, the trade-study-report skill of the Claude for Manufacturing plugin treats residual risks, meaning whatever the chosen option still carries, as a mandatory part of its decision memo.